Roughly 10 lines of code were enough for a client to display default values in MCP elicitation forms (on-demand requests for user input), according to a working implementation. That small cost matched a design goal of keeping clients simple. Two other choices shaped the design: defaults stayed optional for backward compatibility, and no new mechanism was invented, since BooleanSchema already had the TypeScript field `default?: boolean` to imitate. This was the rationale of the Model Context Protocol proposal SEP-1034, created on 2025-07-22 and now in Final status.